Cutting the cost of a Claude Opus 5.6 request cannot be done by disabling thinking. The model keeps adaptive thinking running on every request, and `thinking: {"type": "disabled"}` produces a 400 error no matter which of the five effort levels accompanies it. The fix for migrated code is to delete the `thinking` field (`Thinking` in C# and Go) and manage thinking and cost through the effort parameter, as this Python call does:

```python
response = client.messages.create(
    model="claude-opus-5-6",
    max_tokens=4096,
    messages=[{"role": "user", "content": "Summarize this changelog"}],
    output_config={"effort": "low"},
)
```